# When Coding Stops Being the Bottleneck: DoorDash's Small Teams

In an episode of Office Hours with Boris Cherny, an interview series in which the creator of Claude Code at Anthropic talks with technical leaders, Cherny and DoorDash co-founder and CTO Andy Fang discussed how faster coding changes the shape of an organization.

Cherny began from the old constraint. The speed of coding, he said, used to be the limiting factor on the speed of delivery, and that limit dictated how teams were set up, why process and org reviews existed, and how often check-ins happened. With engineering now so fast, he argued, companies are forced to rethink all of it.

Fang answered by pointing at the small team. A group of 3 to 5 people can now do much more, he said, and a company should invest in making that unit move as fast as possible. Getting it to work 3 to 5 times faster is, in his words, "totally game changing for the org."

Speed, for Fang, is measured at the customer. He noted that the work is not just engineering, since it involves design and cross-functional support. DoorDash's ultimate success metric, he said, is customer value delivered faster, proven not only by code getting merged but by customers seeing the product live sooner.

The change also has a human cost that Fang asked leaders to recognize. He described it as a kind of identity crisis for engineers who have long been tied to the craft of the code they write. His advice was that engineering leaders use AI themselves, which helps them encourage their teams and gives them empathy for the anxiety or stress of changing how one works. Playing with the tools, he said, is the best way to see both how powerful they are and how drastically a workflow needs to change.